**My `curl -X OPTIONS` check came back with a 200, so my connector is fine for the Claude add-ins in Excel and Word, right?**

The status is only one of three conditions. For the preflight test, such as

```bash
curl -si -X OPTIONS https://mcp.example.com/mcp -H "Origin: https://pivot.claude.ai" -H "Access-Control-Request-Method: POST" -H "Access-Control-Request-Headers: content-type,mcp-protocol-version"
```

Claude for M365 needs the MCP server's response to have a 2xx status, `Access-Control-Allow-Origin` set to `https://pivot.claude.ai` or `*`, and an `Access-Control-Allow-Headers` value that covers every header name you sent. Note that the `*` wildcard in `Access-Control-Allow-Headers` doesn't cover `Authorization`, which must be listed explicitly if the server receives it.

Passing all three proves only that the preflight works. The responses to the add-in's `POST` requests need their own CORS headers, and this command doesn't check them.